The Health Breach Notification Rule is covered in the FTC enforcement trends of the Privacy Currency Watch, a reference file in Anthropic's privacy-legal plugin last verified on 2026-05-10. On health data, the file notes that the Federal Trade Commission reads the rule expansively and names three settlements that show this: GoodRx, BetterHelp and Premom. It advises verifying the rule's current scope.